The shared build server at a robotics lab keeps filling up. Marguerite, a firmware developer there, runs Claude Desktop Code sessions on it over SSH, and the host has a `WorktreeCreate` hook that makes a working folder for a session. After archiving a session, she logs in and removes the leftover folder by hand.

Claude Desktop v19.39161.1 (2026-12-17) added a Delete folder button to archived SSH sessions. It applied to third-party (3P) installs without the Admin Console, which describes her lab's setup. After the person confirms, the host's `WorktreeRemove` hook deletes the folder that the host's `WorktreeCreate` hook made.

The deletion takes the folder with everything in it. Before Marguerite confirms, she should copy out any logs or unfinished work that she still needs from that folder.